**Reconciliation sheet of the close packet**

The Reconciliation sheet is Sheet 2 of the close packet workbook defined by the month-end-prep skill in Anthropic's small-business plugin. It places ledger deposits side by side with payment processor settlements. Its seven columns are Date (Ledger) for the deposit date, Amount (Ledger) for the deposit amount, Processor (PayPal, Shopify, Square or Stripe), Date (Processor) for the arrival date, Amount (Processor) for the net payout, Delta and Status. Delta is the ledger amount minus the processor amount.